During a network cleanup at a university lab, someone repointed the research assistant's callback hostname at a machine on the private campus network. Notifications about agent sessions ended abruptly, although the server itself is healthy.

Anthropic checks the address when it connects to a Claude Managed Agents webhook endpoint (Managed Agents is in beta). If the URL resolves to a non-public IP address at that time, the endpoint is set to `disabled` immediately. The machine-readable `disabled_reason` reads `auto-disabled: endpoint URL resolved to an invalid address`.

To recover, the lab makes the hostname resolve to a public address again, serving HTTPS on port 443, and then re-enables the endpoint in the Claude Console. Whatever was emitted during the disabled period will not be replayed.